**Q: A labmate told me Enrichr MCP Server gives you one fixed style of output and no way to save results to a file. I'd like something shorter to read and a file to keep. Am I out of luck?**

Your labmate is mistaken on both points. The Claude marketplace listing for Enrichr MCP Server, a Model Context Protocol (MCP) server by Tianqi Tang for gene set enrichment analysis using the Enrichr API, says its output format is configurable. There are three choices: detailed, compact or minimal. The listing also includes exporting results to TSV (tab-separated values) files as a feature, which covers the file you want to keep.